An online course platform runs a quiz generator in containers, and its developer wants the client code to contain no credentials at all. He set a workspace ID and the path to an identity token, yet the Anthropic SDK never attempts a token exchange.

He is missing two of the settings that switch on Workload Identity Federation (WIF), which trades an identity provider's JWT for a short-lived Claude API token. The direct environment-variable path works with no constructor arguments, but activates only when the rule ID, the organization ID and a token source are all set:

```bash
export ANTHROPIC_FEDERATION_RULE_ID="fdrl_..."
export ANTHROPIC_ORGANIZATION_ID="<organization UUID>"
export ANTHROPIC_IDENTITY_TOKEN_FILE="/var/run/secrets/anthropic.com/token"
```

`ANTHROPIC_IDENTITY_TOKEN` can stand in for the file variable. The organization UUID appears on the Organization settings page of the Claude Console. The SDK reads `ANTHROPIC_WORKSPACE_ID` too, but the path activates with or without it.